**Q: How can I point the `AnthropicGoogleCloud` TypeScript client at a URL of my choosing?**

Set the `baseURL` option, or the environment variable `ANTHROPIC_GOOGLE_CLOUD_BASE_URL`. Normally the client in `@anthropic-ai/google-cloud-sdk`, which accesses Claude Models on Google Cloud (Anthropic managed), builds its base URL from three settings: `project`, `location` and `workspaceId`. A `baseURL` overrides that derived address.

```ts
import { AnthropicGoogleCloud } from '@anthropic-ai/google-cloud-sdk';

const client = new AnthropicGoogleCloud({
  baseURL: 'https://my-proxy.example.com',
});
```

With an explicit `baseURL` you need no `workspaceId`, since that option is required only when the URL is derived. Skipping the Google bearer token is controlled separately by the `skipAuth` option, which is meant for gateways that authenticate upstream.